The claude.ai recovery step for an Inference hooks denial is an edit, and it applies in Claude Desktop and the mobile apps too. Inference hooks let a Claude Enterprise organization's AI security server block a request before Claude sees it. The user edits the denied message, or an earlier one, and does not send a corrected copy as a new message. One caution holds on the web and in Claude Desktop: the edit resends the message's attachments unless the user removes them.